Claude Desktop on Linux (beta) does not update itself. New versions arrive with the system's regular package updates:

```bash
sudo apt update && sudo apt upgrade
```

When installing from Anthropic's apt repository isn't possible, the alternative is a downloaded .deb file. Choose the one for the machine's architecture, x64 or arm64, and install it from the download folder:

```bash
sudo apt install ~/Downloads/claude-desktop_amd64.deb
```

A downloaded .deb does not opt the computer into regular package updates. For that reason, installing with apt or setting up the apt repository is highly recommended.